`max_list_cost.currency` states the currency of a Managed Agents deployment's budget, which is the spend ceiling copied onto each session that the deployment creates. In the beta Claude API endpoint `POST /v1/deployments`, the field takes an uppercase ISO-4217 currency code. `USD` is the only currency currently supported. The set of accepted codes is closed, and it gains a member only when a new currency is priced.

```json
"budget": {
  "type": "limit",
  "max_list_cost": {"amount": "1000", "currency": "USD"}
}
```